**Why an event type can be missing from a client's `events/list` result**

An event type that an MCP server advertises may be dropped by the client from the `events/list` result, with a warning in the client's log. SEP-3415, the MCP Events extension proposal created 2026-10-05, makes the exclusion a MUST and the logged warning a SHOULD in one situation: the event type's `inputSchema` has header annotations whose values break the Streamable HTTP transport's constraints. The annotation in question is `x-mcp-header`, which servers use to expose subscription arguments as request headers.